Dmitri has just taken over a colleague's Windows desktop app that is supposed to join Zoom calls, and the only note left behind says "it doesn't work." Before he searches for fixes, he needs to know what kind of failure he has.

The Zoom plugin, a partner-built Claude plugin under `partner-built/zoom-plugin` in Anthropic's knowledge-work-plugins GitHub repository, includes a troubleshooting checklist for the Zoom Meeting SDK on Windows. It begins by sorting problems into two kinds. Build issues happen during compilation and appear as Visual Studio errors. Runtime issues happen when the executable runs, for example while authenticating or joining a meeting. If Visual Studio rejects Dmitri's project, he works through the build items on compiler and linker errors. If the program builds and then fails once it is running, he goes to the runtime items.